**Comparison: Claude in JetBrains' IDE features and Claude in the Junie agent**

Anthropic's customer case study describes JetBrains deploying Claude in two places: in the AI-enhanced features of its development tools, and in Junie, its coding agent.

| | AI-enhanced IDE features | Junie coding agent |
|---|---|---|
| Scope | Documentation generation, user-driven refactoring and agentic workflows | Delegated tasks, from simple changes to complex features |
| Example of the developer's part | Requests an improvement, as in user-driven refactoring | Assigns the task and reviews a plan before changes are made |

**The IDE features.** JetBrains integrated Claude into its suite of development tools. For user-driven refactoring, meaning code improvements that a developer requests, JetBrains' internal benchmarks showed a 59% increase in success over a popular frontier LLM, counted as the ratio of syntactically correct code. For agentic workflows, the case study said Claude excelled in complex scenarios and gave the example of applying GraalVM to a Gradle project, which it called a notoriously complex task. The case study does not name the Claude model version behind these results.

**The agent.** Junie proceeds in four steps: task assignment, project exploration, solution proposal, and task execution and testing. After analyzing the codebase for context, it puts a plan before the developer, then implements and tests the code and adjusts it if needed. The workflow balances agent autonomy with developer control.

**How the two relate.** JetBrains regards autonomous coding agents as a new AI tool that complements the traditional IDE (integrated development environment) and can increase end-to-end developer productivity. Junie product leader Andrew Zakonov expects agents to multiply development speed, improve code quality, and make coding more pleasant and fun by helping developers find better creative solutions.